Does a small team running sessions in its own sandboxes have to write the loop that asks for new jobs, confirms them and reports that it is still alive? Tomás, the only backend developer at a tutoring startup, had set aside a week for exactly that. The Claude API's beta Environments reference notes that three endpoints, Poll for Work, Acknowledge Work and Record Heartbeat, are called automatically by the pre-built environment worker provided in the SDKs and CLI. That worker orchestrates sessions with self-hosted sandbox environments. The three endpoints are documented as a reference, and developers do not need to invoke them directly. Tomás can use the pre-built worker and leave those calls to it.